Step 7 of the competitive-analysis skill in Anthropic's anthropics/financial-services repository is comparative analysis. It places companies side by side on dimensions such as scale, growth and margins, and each cell combines a three-dot rating with the actual figure. The skill's template uses placeholder companies and sample numbers:

```
| Dimension | Company A | Company B | Company C |
|---|---|---|---|
| Scale | ●●● $160B | ●●○ $45B | ●○○ $8B |
| Growth | ●●○ +26% | ●●● +35% | ●●○ +22% |
| Margins | ●●○ 7.5% | ●○○ 3.2% | ●●● 15% |
```